**Examples of everyday Claude work to encourage at a nonprofit**

*Staff keep asking me what they're actually supposed to use Claude for. What can I list in our policy as green-lit?*

Claude Academy's example nonprofit AI policy, for Team and Enterprise plans, includes these among its encouraged uses of the organization's Claude account:

- **Drafting and editing:** grant proposals and reports, donor appeals and acknowledgements, newsletters, board memos, job postings
- **Summarizing and analyzing:** meeting notes, survey results, research and policy scans

Both categories carry the policy's two standing rules. A person reviews anything before it leaves the organization, and staff omit names and identifiers that the task doesn't need. Adapt the list using what your own staff said in the check-in survey.